**Q: Grafana Assistant runs everything on one Claude model, correct?**

No. Grafana Labs chose two main models for its multi-agent Grafana Assistant, Claude Sonnet 3.7 and Claude Haiku 3, and split the work between them by difficulty. Maurice Rochau, Senior Product Manager at Grafana Labs, put it this way in Anthropic's case study: "With Claude Sonnet 3.7, we tackle more technically complex tasks while Haiku 3 handles simpler summarization tasks." At the time the case study was written, it also noted that the Sonnet model was soon to move to version 4.